**@mentions of files in the Code tab**

An @mention in the Code tab of Claude Desktop is the `@` character followed by a filename, typed in the prompt box. It adds the named file to the conversation context that Claude Code works from. Cloud sessions have one limit: `@` is able to list files only once the first message has gone out. When the list is empty there, send your opening message with no file and @mention the file in the message after it.